Whether a team builds on the Claude API, Claude Platform on AWS, or Claude Models on Google Cloud (Anthropic managed), it finds Claude Managed Agents at the same stage: beta. That status extends to cloud environments, the `type: cloud` sandbox configurations that sessions run in. The beta header that identifies this release of Managed Agents is `managed-agents-2026-04-01`.